Sketching the data model for a university's software inventory, a developer draws one box labeled "Claude account." Then it turns out that librarians chat with Claude and save content in one place, while a research-computing group runs API jobs in another.

A Claude Enterprise tenant needs more than one box. It has one parent organization, the top-level container that centralizes identity. Linked to that parent are organizations of two kinds:

- claude.ai organizations, where users chat and store content, which describes the librarians;
- Claude Console organizations, where users manage Claude API workloads, which describes the research group.

The inventory should record the parent and each linked organization with its kind. The Compliance API can fill it in: for a key that covers the parent organization, the directory endpoints (organizations, users, roles, and groups) return data from every linked organization of either kind.